**Q: Python snippet for logging subagent calls, please.**

With the Python Claude Agent SDK, import `ToolUseBlock` from `claude_agent_sdk`, loop over `message.content` when the message has content, and test each block's type and name. The `subagent_type` input tells you which subagent Claude invoked. Matching both names covers versions before Claude Code v2.1.63, where `tool_use` blocks said `"Task"`, as well as current ones, which say `"Agent"`.

```python
from claude_agent_sdk import query, ClaudeAgentOptions, ToolUseBlock

async def log_subagents(prompt: str, options: ClaudeAgentOptions):
    async for message in query(prompt=prompt, options=options):
        if hasattr(message, "content") and message.content:
            for block in message.content:
                if isinstance(block, ToolUseBlock) and block.name in (
                    "Task",
                    "Agent",
                ):
                    print(f"Subagent invoked: {block.input.get('subagent_type')}")
```